`build-manifest.mjs`, the manifest generator in Anthropic's claude-for-msft-365-install plugin for the Claude Office add-in, treats the two halves of each `key=value` argument differently. Key names are validated strictly, and an unknown key makes the script fail hard. Values are only shape-hinted, meaning that the script warns about a value with an unexpected shape but does not block on it. The stated reason for this leniency is that an organization's infrastructure may look different.